Solar installers type a one-line request into a field app, and the Java server behind it receives an ordinary `String`. The developer has an agent session running on Claude Managed Agents and cannot see where that string belongs in the request.

Two builders in the Java SDK do the work. The inner one, `BetaManagedAgentsUserMessageEventParams`, describes the user message event, and its `addTextContent` method sets the text. The outer one, `EventSendParams`, is the request, and its `addEvent` method attaches the finished event.

```java
var message = BetaManagedAgentsUserMessageEventParams.builder()
    .addTextContent("Check the panel layout file for spacing errors")
    .build();

var request = EventSendParams.builder()
    .addEvent(message)
    .build();

client.beta().sessions().events().send(session.id(), request);
```

Here `client` is the Anthropic client and `session` is the existing session; the call lives under the `beta()` namespace. When the app shows replies live, the session's event stream has to be open before the send, because it delivers only events that occur after it opens.